**`runc` as a fallback sandbox runtime**

`runc` can run the sandbox pods of self-hosted Claude Managed Agents on Amazon EKS, Azure Kubernetes Service (AKS) or a `generic` Kubernetes cluster whose nodes are unable to run gVisor or Kata. The trade-off is weaker isolation. Under `runc`, the sandboxes where agents execute shell and file tools share the kernel of the node they are scheduled on.